The support lead at a travel booking company wants to run a training exercise. One customer will share their browser while a senior agent and several trainees watch. He also wonders whether two customers traveling together could share one session.

The Zoom Cobrowse SDK, Zoom's toolkit for collaborative browsing on the web, caps both roles. According to the `zoom-cobrowse-sdk` skill in the partner-built Zoom plugin (anthropics/knowledge-work-plugins), a session allows 1 customer and up to 5 agents.

A second customer triggers error 1012, `SESSION_CUSTOMER_COUNT_LIMIT`, so the two travelers cannot join the same session as customers. An agent beyond the fifth triggers error 1013, `SESSION_AGENT_COUNT_LIMIT`. The exercise therefore fits if the senior agent brings at most four trainees, which makes five agents watching one customer.